With an agent, an environment and an uploaded file in hand, PHP code can open a Claude Managed Agents session that brings all three together. Each goes in by ID: the agent as `agent: $agent->id`, the environment as `environmentID: $environment->id`, and the file inside `resources`. This example also sends `asyncTools: ['type' => 'enabled']`. The method receiving these named arguments is `$client->beta->sessions->create`, shown for PHP SDK 1.0.0 or later.

```php
use Anthropic\Beta\Sessions\BetaManagedAgentsFileResourceParams;

$mount = BetaManagedAgentsFileResourceParams::with(fileID: $file->id, mountPath: '/data.csv');

$session = $client->beta->sessions->create(
    agent: $agent->id,
    environmentID: $environment->id,
    asyncTools: ['type' => 'enabled'],
    resources: [$mount],
);
```